**The session is still working after access was removed**

Work can continue in an agent session even after its owner has lost Google Cloud access. On Claude Models on Google Cloud (Anthropic managed), Google Cloud IAM controls access to Claude Managed Agents (beta), but withdrawing that access is not a stop control for sessions in progress. Ending the work means following the Managed Agents stop steps. The first is to send a `user.interrupt` event on its own. Later steps deal with any schedule, exposed keys and open workflow runs, and archiving or deleting has to wait until the session is `idle`.